Executor-advisor is the name for a Claude multimodel design built around escalation. The executor escalates when it meets a hard decision, and the advisor is the model that receives that decision. Only the difficult calls are described as moving upward in this pattern. Like other multimodel strategies on Claude Platform, it pairs a lower-cost model with a frontier model so that most tokens are billed at the lower rate.